An analytics lead has the sample spreadsheet chat running and now wants the agent to behave differently. In the assistant-ui × Claude Managed Agents quickstart, the analyst is defined in `agents/spreadsheet-analyst.md`. He edits that file and then runs a bare apply, with no directories after it:

```
ant apply --yes
```

This publishes the edit as a new version of the agent, and the next session picks it up. Since each conversation has its own Managed Agents session, he starts a new chat to see the change.

The quickstart's CLAUDE.md tells Claude to offer extensions of this kind only after the base app works, to ask which ones the user wants, if any, and to take exact shapes from the `/claude-api` skill's `shared/managed-agents-*.md` docs.